**Q: What can I do with API keys through the Claude API's organization endpoints?**

A: Six operations are available, all under the path `/v1/organizations/api_keys`: list, retrieve, update, enable, disable and revoke. Listing works on the base path, and the other five act on one key, identified by `{api_key_id}` in the URL. List and retrieve use GET, while update, enable, disable and revoke use POST.

```
GET  /v1/organizations/api_keys
GET  /v1/organizations/api_keys/{api_key_id}
POST /v1/organizations/api_keys/{api_key_id}
POST /v1/organizations/api_keys/{api_key_id}/enable
POST /v1/organizations/api_keys/{api_key_id}/disable
POST /v1/organizations/api_keys/{api_key_id}/revoke
```

In order, those lines are list, retrieve, update, enable, disable and revoke.